**A server-side fallback answered one turn with a different model than we asked for. Do we now clean up the history before the next Claude request?**

Keep sending the whole conversation. For models with preserved thinking, such as Claude Fable 5.2, model changes that your code didn't make are handled the same way as deliberate ones. That covers a router, a fallback after a refusal, a server-side fallback, and a turn taken by another provider's model. Two special cases need attention. A turn that contains a `fallback` block has its own rule about which blocks to leave out when you send that turn back. Also, any of these switches can pick a model that doesn't accept system messages.